Releases at an orchestra's sheet-music app all ship through GitHub Actions. The maintainer is connecting a Claude agent to the score-catalog MCP server on a private network and asks whether that existing identity can stand in for hand-copied credentials.

It can, through programmatic access for MCP tunnels, which are in research preview on Claude Platform. In this mode the tunnel stack deployed in the private network presents tokens from an identity provider through Workload Identity Federation. GitHub Actions is one example of such a provider, along with a Kubernetes cluster, AWS IAM and Google Cloud.

The organization needs a registered OIDC issuer for the chosen provider. If it has none, the maintainer registers one in the Claude Console on the **Issuers** tab of the Workload identity page, `platform.claude.com/keys/workload-identity`. A federation rule with the `workspace:manage_tunnels` scope is also required.